`skipDangerousModePermissionPrompt` set only in `.claude/settings.local.json` isn't enough for a Claude Code background session, which then starts with the bypass request ignored. With `--allow-dangerously-skip-permissions` ignored, `bypassPermissions` is left out of the session's `Shift+Tab` cycle of permission modes. With `--permission-mode bypassPermissions` or `--dangerously-skip-permissions` ignored, the session starts in Manual mode instead. To fix it, add this to `~/.claude/settings.json`, then start a new background session:

```json
"skipDangerousModePermissionPrompt": true
```